**Getting a plugin listed in the Claude directory**

A listing in the Claude directory depends on approval, and approval follows two earlier steps: building the plugin and submitting it. Access to the submission step comes with a condition, because it is open to developers on paid Claude plans. The place where that submission happens is the directory submission portal, announced by Anthropic on September 25, 2026.